Interleaving, meaning thinking between tool calls, changes the upper limit on `budget_tokens` in Claude Platform's deprecated extended thinking. The budget then spans every thinking block in a single assistant turn, which is why it may be set above `max_tokens`. The new ceiling is the model's context window, and a budget beyond that window gets a 400 error. Extended thinking interleaves only with the `interleaved-thinking-2025-05-14` beta, on models such as Claude Opus 4.5 and Claude Haiku 4.5.